A storage destination is the entry that represents your bucket under **Storage destinations** in the Claude Console, and it restricts naming in Enterprise Frontier Safeguards (EFS, in beta). If you delete a customer-owned Amazon S3 bucket that a workspace has used, don't create it again under the same name while that entry is listed. Set up a new bucket with a new name instead.